**Who grants access to the self-hosted version of Claude Managed Agents? I heard that another group at my company has it already.**

Access is requested through your Anthropic account team, so contact them if you need it granted. You may not need to, though. If you belong to a Claude Console organization that already has access, sign in to the Claude Console at https://platform.claude.com and switch to that organization. What counts is your own membership in the organization that has access, so check whether you're a member of the one that the other group uses. If you aren't in any such organization, the account team is the route for requesting self-hosted Claude Managed Agents.